**Q: After discovery, which MCP protocol version should my client use?**

Pick one from `supportedVersions`. In the Model Context Protocol (MCP) specification version 2026-07-28, the result of `server/discover` is called a `DiscoverResult`, and its `supportedVersions` field lists the protocol versions that the server supports. The client should choose one of the listed versions for its subsequent requests. In this excerpt of a result, the server offers a single version:

```json
{
  "supportedVersions": ["2026-07-28"]
}
```

Here the client's only choice is `2026-07-28`. When a client requests a version that the server does not support, it has to handle `UnsupportedProtocolVersionError`. The complete selection flow is defined under Protocol Version Negotiation in the specification.